During a kickoff call, a web-design agency mentions that it won't be the one using the copywriting assistant it is licensing. It plans to put the assistant in front of the shops whose websites it builds. The vendor's onboarding engineer had been about to run the standard steps.

The vendor offers Enterprise Frontier Safeguards (EFS), a beta feature that stores retained prompts and responses in the vendor's Cloud Storage bucket, on Claude Models on Google Cloud (Google managed). The standard onboarding covers a new end customer who uses the platform's product and bucket: check the eligibility list, create a user profile, confirm its status is `active`, and send requests. The agency is a special case because it serves Claude to its own customers. For such an end customer, the platform must follow EFS's customer eligibility rules, so the engineer should read those rules before onboarding the agency.